**Where does `effort` go when starting a Managed Agents session with overrides: next to `model` or inside it?**

Inside it. For a single session in Claude Managed Agents (beta), the effort level is set within the `model` object of the `agent_with_overrides` value. That object replaces the agent's own `model` object completely, so give the model `id` there too. In this Python call, `chosen_effort` holds the level you want:

```python
session = client.beta.sessions.create(
    agent={
        "type": "agent_with_overrides",
        "id": agent.id,
        "model": {"id": "claude-sonnet-5-6", "effort": chosen_effort},
    },
    environment_id=environment.id,
)
```

The level has to be one that the named model supports, or the request fails with a 400 error. Leaving `effort` out of a `model` override runs the session at that model's default level.